**Q: We keep our Claude Enterprise plugins in a GitLab repo. Do we have to upload each one by hand, or can a marketplace pull from Git?**

A marketplace, the container that holds plugins, can pull from Git. Each marketplace has a source, and there are four values.

With `manual`, plugins arrive by upload. Uploads happen in claude.ai or, when the organization owns the marketplace, through the Plugins API. With `github`, `gitlab` or `public_git`, plugins are synchronized from a Git repository that the marketplace's owner connected.

Your case matches the `gitlab` source. Once a marketplace is synchronized, the repository is where you make changes, because that marketplace accepts no uploads. The Plugins API is available to Claude Enterprise organizations only.